**Q: Sample code for the Claude Enterprise Spend Limits API passes `suppress_notification`. Should I copy that, and is it only for approvals?**

Copy it when your own system notifies the requester of the decision, for example when your approval tool sends its own message to the member who asked for a higher spend limit. That is the situation the option is meant for.

It isn't limited to approvals. You can pass `suppress_notification: true` whichever way you resolve an increase request. Here is a denial in the Python SDK, which needs an Enterprise Admin API key with `write:spend_limits`:

```python
import anthropic

client = anthropic.Anthropic()

increase_request = client.beta.organization.spend_limits.increase_requests.deny(
    "slir_01AbCdEfGhIjKlMnOpQrSt", suppress_notification=True
)
```